**Measuring what a plugin contributes**

To show how much a Claude Code plugin adds, `claude plugin eval` normally tries a case in two conditions: plugin loaded and plugin absent. Transcript-resuming cases that set `context.history_file` default to a single condition instead. The plugin-absent runs are called the no-plugin baseline. The comparison between the plugin's runs and the baseline is reported as `Δ`, and anyone reading the JSON output finds the baseline runs at `cases[].arms.without`. An author who wants only the runs with the plugin loaded can drop the baseline by passing `--ablation none`.